**Q: Zoom meeting ends, webhook fires. What do I save for billing?**

In the minutes-calculation guide of the partner-built Zoom plugin (anthropics/knowledge-work-plugins), the `meeting.ended` webhook event goes to `handleMeetingEnded(payload)`, which inserts one billing record into the database. It takes eight fields from `payload.object`: `id`, `uuid`, `topic`, `host_id`, `start_time`, `end_time`, `duration` and `participant_count`. Most are renamed on the way in. The `duration` value is saved as `durationMinutes`, and `id` becomes `meetingId`.

```javascript
async function handleMeetingEnded(payload) {
  const { object } = payload;
  await db.meetings.insert({
    meetingId: object.id,
    uuid: object.uuid,
    topic: object.topic,
    hostId: object.host_id,
    startTime: object.start_time,
    endTime: object.end_time,
    durationMinutes: object.duration,
    participantCount: object.participant_count
  });
}
```